**A tour of report-builder's reference files**

Five reference files support the report-builder skill in Anthropic's Small Business plugin (repository anthropics/knowledge-work-plugins). Each one backs a part of what the skill tells Claude to do.

`reference/saved_reports.md` stores report definitions and is appended to over time. Claude checks it first on every run so that an owner is never interviewed about a report they already defined. At the end of a run, the spec is appended here with its creation date and cadence, which turns a one-off report into a recurring one. Most installed runtimes make the skill folder read-only. When this file can't be written, Claude saves to `report-definitions.md` in the owner's working directory and tells the owner the location, because the skill treats a silently failed save as no better than never saving.

`reference/report_spec.md` gives the spec format, with worked examples. A spec is the resolved definition of a report: its metrics, grouping, comparison, period and cadence.

`reference/data_sources.md` maps metrics to connectors and lists fallbacks. Once the skill is invoked, Claude pulls the data without asking permission. Having no connectors does not block the run, since the CSV path is a first-class mode.

`reference/gotchas.md` lists the failure modes that produce confidently wrong reports.

`reference/output_template.md` sets the exact structure for the chat summary and the workbook. These two artifacts are always delivered, with the summary first and the XLSX second. The summary leads with what changed and what it means rather than a table dump. The skill regards it as the product and the workbook as the appendix, on the view that the owner wants a decision, not a spreadsheet.